**Question:** I'm nervous about enabling SSH/WSL session cleanup in Claude Desktop on third-party (3P). Will it wipe our repos or worktrees on the servers?

**Answer:** No. When the app automatically deletes an SSH or WSL Code session under `codeSessionRetentionIncludeSshAndWsl` (Claude Desktop 18.19841.0 or later), it removes the session and its own copy of the conversation on the user's device. Every file on the SSH host or inside the WSL distribution remains: project files, worktrees, and Claude Code's own transcripts. Claude Code keeps those transcripts at any age by default, though you can give them an age limit. One consequence for WSL: since the distribution lives on the user's device, the conversation of a WSL session is still on that device after the session is deleted.